**Finding out how much each skill is used in an Enterprise organization**

An administrator who wants to see usage figures for each skill in an organization can get them from the Claude API. Two conditions apply: the organization needs a Claude Enterprise plan, and the request needs an API key carrying the `read:analytics` scope. The metrics come back ordered by skill name unless another sort is requested, split into pages linked by a cursor. The call that does this is named Get Skill Usage, at `GET /v1/organizations/analytics/skills`.